# Troubleshooting: an MCP request fails with error code -32042

**Scope.** This entry describes Model Context Protocol (MCP) behavior as accepted in SEP-1036 (Final, created 2025-07-22). The proposal is a historical record, so check the current MCP specification for later changes.

**Symptom.** An MCP client sends a request and receives an error like this one:

```json
{
  "jsonrpc": "2.0",
  "id": 2,
  "error": {
    "code": -32042,
    "message": "This request requires more information.",
    "data": {
      "elicitations": [
        {
          "mode": "url",
          "elicitationId": "550e8400-e29b-41d4-a716-446655440000",
          "url": "https://oauth.example.com/authorize?client_id=abc123&response_type=code&...",
          "message": "Authorization is required to access your Example Co files."
        }
      ]
    }
  }
}
```

**Cause.** Code `-32042` is `URLElicitationRequiredError`. The server cannot process the request until the user completes a URL mode elicitation, an interaction at an external URL that does not pass through the client. Servers MUST NOT use this error unless the user interaction requires URL mode elicitation, so from a conforming server it does not signal some other kind of failure.

**Fix.** Read the `error.data.elicitations` array. Each entry MUST be a URL mode elicitation with its own `elicitationId`. The client must handle the error just as it would handle an `elicitation/create` request, because the two are equivalent. A server picks the error form to make plain that the elicitation belongs to this particular failed request. Once the elicitation completes successfully, the client may retry the original request automatically.

**If the client stays stuck afterwards.** A `notifications/elicitation/complete` message is one signal a client MAY use to trigger that retry, refresh its interface, or otherwise carry on. Delivery of that notification is not guaranteed, though. A client must not wait for it forever, and it SHOULD give the user a manual way to continue when the notification never shows up.